**Claude Enterprise seat type migration: data is preserved**

The Claude Enterprise seat type migration converts an organization's Standard and Premium seats to a single Claude Enterprise seat, and it preserves all data. Conversations, projects, memories and uploaded files all come through the change, so users do not lose their conversation history or their projects. The organization keeps the same UUID, and no new org is created. There will be a disruption at the time of transition: users may be unable to access Claude while Anthropic performs the migration.